**Worked example: one MCP client, two servers, under SEP-985**

Consider a Model Context Protocol (MCP) client that reads the `WWW-Authenticate` header and can also probe for metadata. It connects to two servers under the design of SEP-985, the Standards Track proposal created on 2025-07-16 to align MCP with RFC 9728. In each case the client needs the server's protected resource metadata, which contains the authorization server URL.

**Server A sends the header.** The client makes an MCP request without a token and receives 401 Unauthorized with a `WWW-Authenticate` header that includes `resource_metadata`. It extracts that URL, fetches it, and obtains the metadata. The header predates SEP-985 in the MCP spec, and the proposal continued to support it, so Server A's approach remains valid.

**Server B does not.** Server B sits behind a centralized authentication service, and adding the header from the backend is infeasible. Its 401 response arrives without the header. The client requests `/.well-known/oauth-protected-resource`, a location that MCP already classed as MUST-support, and finds the metadata there.

From this point the two cases match. The client validates the metadata, requests `/.well-known/oauth-authorization-server` from the authorization server, completes the OAuth 2.1 flow, and repeats the MCP request with an access token.

The client reached both servers because it could probe, which illustrates the improved interoperability SEP-985 described for clients that already supported probing. Server A kept its header and Server B relied on an existing path, consistent with the proposal's description of itself as fully backward-compatible. SEP-985 is Final and preserved as history; authoritative requirements come from the current MCP specification.